Three bids side by side show a buyer three prices and hide the omissions: one supplier may have given no lead time, no minimum order and no word on accepting the right of access. The claude-for-manufacturing plugin addresses this by checking each mandated field when a bid is ingested, instead of relying on whatever gap happens to be noticed. The result is the `fields_missing` list, which the supplier-bid contract names as its own reason for existing.